Top recommendations for books, video courses, upcoming live events, curated learning plans and more are what one Claude marketplace listing says a user will get after telling Claude what they are looking for. The recommended material comes from a catalog of resources for developing technical and professional skills. The plugin that makes this claim is O'Reilly, which connects Claude to the O'Reilly catalog.